A freight brokerage has two needs in Slack. Only the claims channel should have Claude working with the claims tracker, while everyone in the company should be able to ask Claude about the routing handbook.

Both are solved by where a Claude Tag Bundle is attached. A Bundle is a named set of access, such as connectors and repositories, and each attachment of it is called a Bundle target. The Claude Tag API, in beta for Claude Enterprise organizations only, attaches Bundles at two levels:

* **Channel:** attach the claims Bundle to the claims channel, and Claude can use it in that channel.
* **Workspace:** attach the handbook Bundle to the Slack workspace, and Claude can use it across the workspace, in public and private channels alike.

The brokerage ends up with two Bundles and two Bundle targets.